**Q: What was broken in Anthropic's finance workflow before Claude Cowork, and what did the team do first?**

By Anthropic's account in its guide "How teams at Anthropic use Claude Cowork," the finance and strategy team had three problems. Dashboard builds took weeks. Alerts surfaced raw metrics without context, such as "revenue down 3%" instead of "revenue down 3% driven by a dip in APAC enterprise renewals." The knowledge of which data warehouse tables to query, and how to interpret them, lived in two or three people's heads.

The team's first step was to connect Claude Cowork to the data warehouse via MCP (Model Context Protocol) and ask ad-hoc questions against live data. Building skills came afterward.